Meta Ads Skills by PaidSync.ai, a Claude marketplace plugin for Facebook and Instagram ads, can get its data in two ways. It can work from files the user exports out of Ads Manager, or it can work live through the PaidSync connector bundled with the plugin. According to PaidSync.ai's listing, the skills ask for the user's approval before any change is made.